**Several round trips on one MCP request, with no server-side storage**

An MCP server sometimes has to continue one logical request across multiple exchanges without keeping state between them. Two situations stand out: a rolling upgrade, where a retry lands on a newer server version, and load shedding, where a busy instance hands work to another. In both, the accumulated context travels through the client. Model Context Protocol proposal SEP-2322 (Multi Round-Trip Requests, created 2026-02-03) names the field that carries this context `requestState`. The proposal reached Final status, and later protocol changes appear in the current specification and its changelog, not in the SEP.